**Q: Our security team wants visibility into what Claude is doing inside Office files. Can we get that data into our own systems?**

Enterprise admins of Claude for Microsoft 365 can configure OpenTelemetry for this purpose. Once configured, it streams three kinds of data to the organization's own collector, the system that receives the stream: prompts, tool calls and document references. Anthropic says this lets security teams see exactly what Claude does across every app, meaning Excel, PowerPoint, Word and Outlook. Anthropic describes the capability as one for Enterprise admins. For activity breakdowns, there is also the Analytics API, which reports per user, per app, per day.